**Spotify's background coding agent on the Agent SDK**

For coding work done in the background, Spotify built its own agent and ran it on the Agent SDK. The agent is named Honk. Niklas Gustavsson, Chief Architect & VP of Engineering at Spotify, shared the account of its construction in his Code with Claude session, "Coding is no longer the constraint: scaling DevEx to teams and agents at Spotify."